The auto-compact window is the size at which a Claude Desktop Code session on an LLM gateway summarizes its conversation by default, and Anthropic tunes it per model. It sits near 400K tokens when the model ID contains the name of a current model with a native 1M context window, such as `bedrock/us.anthropic.claude-opus-5`. Some sessions, such as scheduled tasks, compact at a larger size. On Claude Desktop versions earlier than 18.19841.1, a Code session on these models compacts near the context window that it assumes.